**Choosing numbers for a renewal slide**

A furniture maker's IT lead is preparing a slide on how heavily staff rely on Claude Code and Cowork. Her draft uses code changes, skill runs, and connector activity. The company's Claude Enterprise organization uses customer-managed encryption keys (CMEK).

That setting changes which figures she can trust. For organizations with CMEK, Anthropic leaves some details of Claude Code and Cowork use out of its usage analytics to protect their data. In the Claude Enterprise Analytics API, two groups of numbers can be zero or lower than actual use:

- Code changes in user activity: lines of code, commits, and pull requests.
- Skill numbers, because skills that users start with a slash command are not counted.

Neither group should be used to measure how much the organization uses Claude Code or Cowork. Connector numbers can also be low, so they are not a safe substitute on the slide.